**Our Claude bot produces insurance quotes, and now product wants it to look up orders too. Does a new capability mean a new architectural layer?**

It may not. Try adding tools to the chatbot's prompt first and see whether that achieves the functionality you need. Tool use gives Claude access to your APIs so it can act on a customer's behalf, for example looking up customer information, retrieving order details or canceling an order. The additional tools can include prompt chains.

Adding tools is one of two less exhaustive options to consider before layering more onto a Claude support chatbot's architecture. The other is optimizing your existing prompts through prompt engineering.